**Telling Claude what to handle and what to escalate**

Suppose a team must launch on October 14 with no open blockers. The person in charge tells Claude that it owns keeping the team unblocked until that date and should read the tracker and the named channels. For each stuck item, Claude determines whether information or a decision is needed and fetches information itself. Matters of scope, timeline or a real trade-off go to the person, batched twice a week. In Claude Tag, this post of goal, ownership and escalations is the ownership message.